**How do I start a self-hosted Claude Managed Agents worker only when a session needs it?**

*I don't want a process polling all day for sessions that arrive a few times an hour. Can Anthropic ping my server instead?*

Yes. Use a webhook-triggered worker. In the Claude Console, define a webhook endpoint that listens for `session.status_run_started` events, and have your handler start the worker when that event arrives. The worker then polls the environment's work queue.

You avoid an idle poller, but you need an endpoint that Anthropic can reach. An always-on worker, by contrast, makes only outbound HTTPS requests. Webhook triggering is supported by the Python, TypeScript and Go SDK workers, and the `ant` CLI worker doesn't offer it. Prebuilt self-hosted workers for Managed Agents are in beta (header `managed-agents-2026-04-01`).